A chef is preparing a talk for local growers about a restaurant that cooks with produce from nearby farms. Before choosing a visual style for the slides, he wants to know whether a garden-colored look was meant for a subject like his.

The Botanical Garden theme, part of the theme-factory skill in Anthropic's anthropics/skills GitHub repository, answers this under its heading "Best Used For." It lists five uses: garden centers, food presentations, farm-to-table content, botanical brands and natural products. The chef's talk falls under two of them, since it is a food presentation and its subject is farm-to-table cooking.

Botanical Garden is described as a fresh and organic theme with vibrant garden-inspired colors for lively presentations. Its palette is Fern Green, Marigold, Terracotta and Cream. The chef can check the list in `skills/theme-factory/themes/botanical-garden.md`.